A competitor's product demo or free trial shows its UX, its features and how it onboards users, and that information comes straight from the competitor. The same is true of its website, blog and resource center, social media profiles, webinars and events, newsroom and press releases, and job postings. Anthropic's Marketing plugin groups these seven as primary sources of competitive intelligence in its competitive-brief skill.